**Highly sensitive personal data in Claude Cowork: OK or not?**

Only inside the boundary that your organization's IT team has explicitly approved. Outside that boundary, Claude Cowork isn't the right tool for highly sensitive personal data.

The approval has to be explicit, so don't treat the absence of an objection as permission. If you don't know where the approved boundary lies, ask your IT team before you begin. It also helps to check the folder you plan to point Claude at, since that folder determines what Claude can read, write and, with your confirmation, delete. Keep any such data that falls outside the approved boundary out of it.